Mei receives a schema from a partner's server, and nothing in it says which version of the validation rules it follows. She is tempted to let her validator library pick whatever it prefers.

The Model Context Protocol (MCP), specification 2026-07-28, removes the guess. MCP validates with JSON Schema, and a schema lacking a `$schema` field defaults to the dialect (the version of JSON Schema) called 2020-12. This one is read as 2020-12:

```json
{
  "type": "object",
  "properties": {
    "name": { "type": "string" },
    "age": { "type": "integer", "minimum": 0 }
  },
  "required": ["name"]
}
```

Implementations MUST support at least 2020-12, and implementors are RECOMMENDED to use it. Mei should validate the partner's schema as 2020-12. If her client handles additional dialects, it SHOULD document which ones.